George Johnson, Chief Operating Officer of Workforce Operations and Demonstration Services at Advantage Solutions, commented in Anthropic's case study on the company's event manager compliance tool, which is being built in part with Claude Code and is on track to redirect over 70,000 labor hours a year. He said the figure "is not an abstraction" and stands for real people, real shifts and real time moving from paperwork back to teammates. By his account, those teammates are now training faster, staying longer and being present on the floor. His summary: "That's not an efficiency story. That's a people story."